**Keeping a large team off the most expensive setting**

Patrice administers Claude Code for two hundred engineers on an Enterprise plan. Some of them run every task at the highest intensity, and his reminder messages in the team chat have changed little.

On Enterprise plans, an admin can set a maximum effort level per model. The effort level tells the model how many resources to spend on a task, and engineers can set it in several ways, including a launch flag, a slash command, a settings file and an environment variable. Whichever method wins, the organization's cap limits the result.

Engineers will see the cap in two ways. Levels above it do not appear in the `/effort` picker. If someone asks for a higher level with `/effort` or `--effort`, for instance `claude --effort max` on a model capped lower, Claude Code runs at the cap and tells them so.